A tutoring marketplace first checked tutor reviews one at a time through the Claude API with `max_tokens=200`. The developer now puts thirty reviews in each prompt but has left that limit untouched, even though the answer may have to describe many flagged reviews instead of one.

Moderating several messages in one prompt, known as batch moderation, can produce a longer response, so the `max_tokens` parameter might need to go up. Anthropic's Python batch example sets it to 2048. Here `client` is the SDK client and `assessment_prompt` is the text holding the reviews and unsafe categories:

```python
response = client.messages.create(
    model="claude-haiku-4-5-20251001",
    max_tokens=2048,  # Increased token limit to handle batches
    messages=[{"role": "user", "content": assessment_prompt}],
)
```

Before raising it further, the developer can look up the chosen model's maximum number of output tokens in Anthropic's "All models" table.